A code reviewer at a museum notices that the collection team's Model Context Protocol (MCP) server asks the login service about each token and lets the caller in whenever the reply says the token is live. She wonders whether one check is enough.

It isn't. With token introspection (RFC 7662), where the MCP server asks the authorization server about an opaque token, the server must reject the token unless all three conditions hold:

| Field | Requirement |
| - | - |
| `active` | Must be `true`. |
| `aud` | Must be present and contain the expected audience, usually the server's URL. |
| `exp` | Must be in the future. |

RFC 7662 makes `aud`, `scope` and `exp` optional. The team should check that their authorization server returns them and enable any that it omits. A token whose response lacks `aud` or `exp` is rejected.